Restoring an AI agent to a known good state, instead of rebuilding it from scratch, becomes possible once a baseline of its normal behavior has been captured. That recovery point helps after a compromise by a malicious actor or a configuration change that degrades performance. The same baseline provides a behavioral attribute for attribute-based access control (ABAC), which lets an organization flag or restrict out-of-pattern requests. These are the two purposes that Anthropic's Zero Trust for AI agents guide gives for baselines.